`client.post("/foo", ...)` shows how the Anthropic Python SDK calls an undocumented endpoint. The client exposes HTTP verbs as methods, `client.get` and `client.post` among them, and requests made this way honor the client's options, such as retries. Here `/foo` stands in for the path, and the `httpx2.Response` result is decoded with `.json()`.

```python
import httpx2
from anthropic import Anthropic

client = Anthropic()

response = client.post(
    "/foo",
    cast_to=httpx2.Response,
    body={"my_param": True},
)

print(response.json())
```